# Worked example: which Claude Code sessions report to the organization's collector

An administrator filled in **OTLP endpoint** in the Enterprise Admin Console. Claude Code sessions that export send metrics and logs, plus traces if **Export traces** is on, directly to that OpenTelemetry collector without going through Anthropic. The question is which terminal sessions export. Three computers show the rules for sessions that don't use the organization's connection to its provider or gateway.

**Computer A has no managed settings.** A developer works under a claude.ai login, later with an Anthropic API key, and later with a base URL of their own. None of these sessions sends anything to the collector.

**Computer B names the organization in `allowedAdminConsoleOrgUUIDs`.**

| Session | Sends to the organization's collector |
| - | - |
| Can use a claude.ai login or `CLAUDE_CODE_OAUTH_TOKEN` for model requests | No |
| Cloud provider that the developer set up | Yes |
| Saved Claude Console key | Yes |
| `ANTHROPIC_API_KEY`, `ANTHROPIC_AUTH_TOKEN`, or `apiKeyHelper` | Yes |

The session in the first row also sends nothing to a collector named in the computer's managed settings. In Claude Code 2.1.331 to 2.1.333, such a session did send to the organization's collector.

**Computer C names the organization in `forceLoginOrgUUID`.** Its managed settings name the organization too, but the last row changes: a session that uses `ANTHROPIC_API_KEY`, `ANTHROPIC_AUTH_TOKEN`, or `apiKeyHelper` doesn't start.

**On all three computers**, a `claude ssh` session sends nothing to the collector.

To check any single session, the developer runs this in Claude Code and reads the **Telemetry** row:

```
/status
```